# Worked example: reading a List Message Batches response

A developer calls `GET /v1/messages/batches`, the List Message Batches endpoint in the Claude API's beta reference. It lists every Message Batch in a Workspace, with the newest batch at the top. A successful (200) response looks like this sample, whose values are illustrative:

```json
{
  "data": [
    {
      "id": "msgbatch_013Zva2CMHLNnXjNJJKqJ2EF",
      "archived_at": "2024-08-20T18:37:24.100435Z",
      "cancel_initiated_at": "2024-08-20T18:37:24.100435Z",
      "created_at": "2024-08-20T18:37:24.100435Z",
      "ended_at": "2024-08-20T18:37:24.100435Z",
      "expires_at": "2024-08-20T18:37:24.100435Z",
      "processing_status": "in_progress",
      "request_counts": {
        "canceled": 10,
        "errored": 30,
        "expired": 10,
        "processing": 100,
        "succeeded": 50
      },
      "results_url": "https://api.anthropic.com/v1/messages/batches/msgbatch_013Zva2CMHLNnXjNJJKqJ2EF/results",
      "type": "message_batch"
    }
  ],
  "first_id": "first_id",
  "has_more": true,
  "last_id": "last_id"
}
```

The outer level has four keys. `data` is an array of `BetaMessageBatch` objects, `has_more` is a boolean, and `first_id` and `last_id` are each a string or null.

Inside `data`, the single batch is identified by `id` and labeled with the `type` value `"message_batch"`. Its `processing_status` reads `"in_progress"`. Five timestamps accompany it: `created_at`, `ended_at`, `expires_at`, `archived_at` and `cancel_initiated_at`.

The `request_counts` object sorts the batch's requests into five groups. In this sample, 100 are `processing`, 50 have `succeeded`, 30 have `errored`, 10 are `canceled` and 10 are `expired`, which adds up to 200.

Finally, `results_url` repeats the batch ID between the batches path and the word `results`, following the pattern `https://api.anthropic.com/v1/messages/batches/{batch id}/results`.